**The `source` field of an `allowedPluginMarketplaces` entry**

`source` is required in every entry of `allowedPluginMarketplaces`, the managed-configuration key (since 1.17377.1) that lists plugin marketplaces in Claude Desktop on 3P (third-party deployments). `github` requires `repo` in case-insensitive owner/repo form and is labeled "GitHub" in the in-app configuration window. `git` requires `url`, an HTTPS Git remote, and is labeled "Git URL". `url` requires `url`, the direct HTTPS address of a hosted `marketplace.json`, and is labeled "Marketplace URL".

```json
[
  { "source": "github", "repo": "example-org/plugins" },
  { "source": "git", "url": "https://git.example.com/plugins.git" },
  { "source": "url", "url": "https://example.com/marketplace.json" }
]
```